After a reorganization, an operations lead at a game studio tries to tear down an access group that her team created with Terraform, and Terraform refuses. The cause is `deletion_protection`, the one optional argument of the `anthropic_beta_rbac_group` resource in the Anthropic Terraform provider (public beta). It is a Boolean that defaults to `true`, and while it is on, Terraform won't destroy or replace the RBAC (role-based access control) group, since either action deletes the group.

The fix takes two steps in order. First she sets the argument to `false` and applies that change:

```terraform
resource "anthropic_beta_rbac_group" "example_beta_rbac_group" {
  name                = "Engineering"
  deletion_protection = false
}
```

Only after that change has been applied can she destroy the group. A replacement needs the same preparation.